`--region` is the AWS CLI option that sets where a KMS key for customer-managed encryption keys (CMEK) on Claude Platform on AWS is created. Its value must be the region of the workspace the key will protect, and the key must be made in the AWS account that hosts your organization.

```bash
aws kms create-key \
  --region <REGION> \
  --description "Anthropic CMEK" \
  --key-usage ENCRYPT_DECRYPT \
  --policy file://key-policy.json
```

In the AWS KMS console, the equivalent is switching to that region first, then opening **Customer managed keys** and clicking **Create key**.